In June 2026, Sofia, a graduate student who writes simulation code, read that Anthropic had released a new and more capable model. She wanted it for her work in Claude Code but could not get to it from the copy she had installed weeks earlier.

The model was Claude Fable 5, introduced with Claude Code 2.1.170 on June 9, 2026. The release described Claude Fable 5 as a Mythos-class model that Anthropic had made safe for general use, and said its capabilities exceeded those of any model Anthropic had made generally available until then. Access required updating to version 2.1.170.

Sofia's fix was to check her version and update:

```
claude --version
claude update
```

The first command reports the installed version, and the second updates Claude Code. Reaching 2.1.170 met the version requirement for Claude Fable 5.